Knowing what is being decided, seeing the options and what favors each, and weighing the effects of a reversal on both admin and members: those are the three things an Owner works through for each Claude Enterprise configuration decision in Claude Academy's deployment course. Even a cheap change gets a sentence saying so. The course's headings for these steps are "Your decision," "The choices you can make," and "If you change this later."